**Q: I'm following the Claude Cookbook's custom skills tutorial. How does it get the first example skill uploaded?**

The tutorial "Building custom Skills for Claude" (published October 15, 2025) starts with a financial ratio calculator. Its files live in `custom_skills/analyzing-financial-statements`, and it is uploaded under the display name "Financial Ratio Analyzer". The notebook does this through a helper named `create_skill`, which wraps one call in the Anthropic Python SDK:

```python
from anthropic import Anthropic
from anthropic.lib import files_from_dir

client = Anthropic(api_key=API_KEY)
skill = client.skills.create(
    display_name="Financial Ratio Analyzer",
    files=files_from_dir("../custom_skills/analyzing-financial-statements"),
)
```

`files_from_dir` takes the path of the skill directory. The Skills API is generally available in SDK 2.x, so `client.skills` needs no beta header. Display names cannot be duplicated, so a skill left over from an earlier run will block the upload.